**The environment as the unit of trust**

"The environment is the unit of trust" is how the README of the claude-quickstarts Daytona demo closes a warning about cost. The demo creates a Daytona sandbox for each managed-agent session it claims from a self-hosted environment's work queue. Anyone who can create a session in the workspace with that environment's `environment_id` therefore gets a sandbox, and it goes on the operator's Daytona bill.